**How do the 4Ds and the AI Capabilities and Limitations course on Claude Academy fit together? Are they competing approaches?**

They aren't rivals. Claude Academy presents them as a single system with two sides. One side is human competencies, which the AI Fluency Framework (the 4Ds, or 4D Framework) describes. The other side is machine properties, which the AI Capabilities and Limitations course describes.

The link between them is that the human competencies respond to the machine properties. The 4Ds set out what a person does when collaborating with AI, and the course explains the properties of generative AI that those skills are answering to: Next Token Prediction, knowledge, working memory, and steerability.